**Q: Wouldn't a plain table of which MCP SDK supports which feature have been enough? Tiers feel like extra machinery to me.**

That option was considered and rejected. SEP-1730, the Model Context Protocol (MCP) SDK tiering proposal created on 2025-10-29, turned down a feature-matrix-only approach because such a table leaves out three things that users need to know: maintenance commitment, quality standards and support expectations.

A checkmark beside OAuth or sampling shows that the feature exists in an SDK, but it says nothing about how well the SDK is maintained or supported. The tiering system was designed to combine feature support with quality guarantees, so that a tier describes both. SEP-1730 has Final status and records the design as it was accepted.